A team running a coding assistant on Claude Managed Agents (beta) wants to try a reworded system prompt in a single session. The stored agent already defines the model, system prompt and tools, and the experiment should affect nothing beyond this one run. The team passes the session's `agent` in the `agent_with_overrides` form, which applies the change for that session only. The same form serves when the one-off difference is another model or another tool set.